Checking a proposed AI use case against a registry, assessing impact under each regime in scope, reading a vendor's AI terms for training-on-data and liability gaps, and stopping an AI policy from falling behind actual practice are all tasks covered by one Claude marketplace plugin. That plugin is named AI Governance Legal, and the registry and policy it works with are the user's own.